**Q: Prepping a Linux box for a local Claude MCP tunnel trial. Is Docker alone enough?**

Not quite. The quickstart for MCP tunnels (research preview on Claude Platform) expects four things from the machine: Docker, Docker Compose, outbound internet access, and OpenSSL 1.1.1 or later. OpenSSL generates the CA and the server certificate that the tunnel's proxy uses.

Most Linux distributions come with OpenSSL preinstalled, as does macOS, so check that your version is at least 1.1.1. If a teammate repeats the setup on Windows, they install OpenSSL separately and make sure the `openssl` binary is on their `PATH`.